A construction company's lawyer has two disputes to log. For one, the check for conflicting relationships is finished. For the other, it is still under way. He wonders whether the second has to wait.

Under the `/matter-intake` skill in the litigation-legal plugin (Anthropic's claude-for-legal repository), both intakes can go ahead, with different consequences. A conflicts status of `cleared` lets the intake proceed.

A status of `pending` also lets it proceed, but the open item stays in view. The skill flags prominently that conflicts are outstanding, both in `matter.md`, the matter's narrative file, and in the matter's log row in `_log.yaml`. The outstanding conflicts then surface again on every `/matter-update` and in `/portfolio-status` until they are resolved. The lawyer will keep seeing the second dispute's open check in those two commands until then.